An education company runs a math tutor on the Claude API that relies on code execution. It now wants to add a school-nurse log containing students' health records, and the developer hopes to turn on patient-data safeguards for that one project only.

HIPAA readiness, the Claude API arrangement for protected health information (PHI), can't be scoped that way. Anthropic enforces it at the organization level, so the tutor would fall under it too. In a HIPAA-enabled organization, a request can be refused with a `400` error that names ineligible features such as `code_execution`. The change also can't be undone: once HIPAA readiness is enabled, the configuration is permanent and no administrator can disable it.

The company should use two organizations. The nurse log goes in a HIPAA-enabled organization, and the tutor stays in a separate one with general-purpose API access.